**How does the ip-legal takedown skill treat legal citations? I've been practicing a long time and want to know what I have to check.**

Plan on checking all of them. The `/ip-legal:takedown` skill, part of the ip-legal plugin in Anthropic's claude-for-legal repository, names inventing citations as something it does not do, and it instructs Claude accordingly. Any cite that does appear is source-tagged, meaning it is labeled with where it came from, and is flagged for verification. The skill's wording for the remaining rule is "no silent supplement": Claude is told not to add citations quietly without that tag and flag.